A technical writer relies on a coding assistant to draft explanations of functions for his team's docs. After a model upgrade, the answers to simple questions came back much shorter, and his instructions listing everything to avoid are not producing the tone he needs.

According to Anthropic, Claude Opus 4.7 calibrates response length to task complexity and is not as verbose by default as Opus 4.6. Shorter answers on simple lookups and longer ones on open-ended analysis are expected. When a use case relies on a specific length or style, Anthropic says to state that explicitly in the prompt.

On tone, Anthropic found that positive examples of the desired voice work better than negative "Don't do this" instructions. The writer would name the length he wants and paste in a sample entry written the right way, replacing his list of prohibitions.